Step 3, "Map", of the patent workflow in the `/claim-chart` skill (Anthropic's litigation-legal plugin) is repeated for each claim element and each target, such as an accused product or a prior-art reference. It tells Claude to take five actions in order: find evidence, quote it verbatim, characterize the mapping, assign a state per cell, and flag open questions. Open questions follow the form "This maps if [X]. Need [teardown / source code / deposition / expert] to confirm."